Private or internal are the only visibility settings accepted for a plugin marketplace repository on github.com or gitlab.com when a Team or Enterprise organization syncs it to claude.ai. A public repository on either host doesn't qualify as the marketplace repository, meaning the one that contains `.claude-plugin/marketplace.json` and lists the plugins. The rule is applied by organization sync, which you set up under **Plugins & skills** or **Plugins** in **Organization settings**.